**Where the Excel demo agent's xlsx skill is stored**

*I've built agents before and I want to read through whatever gives the Excel agent in anthropics/claude-agent-sdk-demos its spreadsheet know-how. Where should I look?*

Go to `.claude/skills/xlsx/` inside the agent folder, `excel-demo/agent`. That directory contains the files of the xlsx skill, which the Excel agent has access to and uses to work with spreadsheets. One file you'll find there is `recalc.py`, at the path `.claude/skills/xlsx/recalc.py`, the script that recalculates formulas through LibreOffice. The agent's own instructions are kept separately, in `CLAUDE.MD` in the agent folder.